**Do I have to write the secret manager permissions for cma-server by hand?**

*Setting up access for a self-hosted Claude Managed Agents server. AWS today, maybe GCP or Vault later.*

The release archive ships a starting file for each secret manager in its `iam/` directory. The goal is one identity for the server, limited to the name prefix reserved in `secret_store`. For AWS Secrets Manager, fill in the placeholders in `aws-secrets-manager-policy.json`, then attach that policy to the identity the server runs as. HashiCorp Vault follows the same pattern with `hashicorp-vault-policy.hcl`: replace its placeholders and attach the policy to the server's identity. Google Cloud Secret Manager works differently, because `gcp-secret-manager-role.yaml` contains commands in its comments, and you run those commands. After any policy change, run `cma-server validate-store` to confirm the setup.